**Values in the Upload File example response**

The example response for the Claude API's beta Upload File method (`POST /v1/files`) describes a PDF named `document.pdf`. Its `mime_type` is `application/pdf`, its `downloadable` field is `false`, and its `scope` object has the `type` `"session"`. These are the values of this one sample upload. The relevant fields, excerpted from the full response, are:

```json
{
  "filename": "document.pdf",
  "mime_type": "application/pdf",
  "downloadable": false,
  "scope": {
    "id": "id",
    "type": "session"
  }
}
```